The `cold-start-interview` skill, which sets up Anthropic's employment-legal plugin in the claude-for-legal repository, names the three settings that it says people adjust most. The jurisdiction list, covering the states and countries where the company has employees, changes as that footprint grows. The high-risk termination flags change as users calibrate "what's actually scary vs. what's noise." The escalation matrix changes as reporting lines shift. Claude is told to mention all three in its closing message after writing the configuration.